**Q: I'm new to trials. Why does a protocol need site monitoring at all?**

The NIH/FDA protocol template for Phase 2 and 3 trials, bundled with the clinical-trial-protocol skill in Anthropic's healthcare GitHub repository (anthropics/healthcare), gives three purposes in Section 10.1.7, Clinical Monitoring. Monitoring is conducted to ensure that the rights and well-being of trial participants are protected. It also ensures that the reported trial data are accurate, complete, and verifiable. Finally, it ensures that the conduct of the trial complies with the currently approved protocol and any amendments, with ICH GCP (International Conference on Harmonisation Good Clinical Practice), and with applicable regulatory requirements.